**Q: I'm new to administering Claude Desktop on 3P. What are the ways to give it web search, and how do I pick?**

Claude Desktop on third-party (3P) has four options:

- **Provider-native**: the provider's own search. It suits Google Cloud's Agent Platform, Microsoft Foundry, the Anthropic API, Claude Platform on AWS, and Claude Models on Google Cloud (Anthropic managed).
- **Built-in**: configured in `managedMcpServers`. Pick it for Amazon Bedrock, a custom gateway, or any provider where you want to choose the backend (Brave, Tavily, Exa, or your own server).
- **Gateway-side**: configured in your gateway, and best for a custom gateway you already run.
- **Remote search MCP**: also configured in `managedMcpServers`, and best for a search MCP you already run or for Amazon Bedrock AgentCore.